# Design note: the life of a tool definition under tool search

This note describes how a tool definition enters and leaves the context window when tool search is active in the Claude Agent SDK, and what that costs. Tool search exists so that an agent can use a catalog of hundreds or thousands of tools. The agent finds and loads the few it needs, and the rest stay out of context.

**Before discovery.** The definition is withheld. All the agent has is a summary of the available tools.

**Discovery.** A task arrives that needs a capability no loaded tool provides, so the agent searches. Up to five of the most relevant tools enter the context by default. This step costs one extra round-trip, and the cost recurs each time Claude searches.

**In use.** A loaded tool remains available on subsequent turns, so later calls to it need no new search.

**After compaction.** Availability ends when the SDK compacts the messages in which the agent discovered the tool. The next time the agent needs that tool, it searches for it again. A long conversation can therefore discover the same tool more than once.

**Trade-off.** For a large tool set, the smaller context on every turn offsets the extra round-trips. The balance reverses for small sets: with fewer than about 10 tools whose definitions fit comfortably in the context window, loading all of them upfront is typically the faster design.